Not every Claude model accepts the same reasoning settings, which matters to anyone trimming a Claude API bill. On some current models, a request that switches reasoning off or assigns it a token budget comes back as a 400 error. Looking up what the specific target model supports therefore comes before any edit, and shorter reasoning is normally obtained through the effort parameter where the model exposes one. The setting that needs this check is the request's `thinking` configuration.